**After upgrading the PHP SDK, `new Client()` throws because of a stale profile name. Wasn't that ignored?**

*`ANTHROPIC_PROFILE` points at a profile I deleted. I also have no `active_config` file, if that matters.*

Earlier releases of Anthropic's PHP SDK did skip it. In the release for Claude API version `2026-10-21`, when the credential lookup reaches an `ANTHROPIC_PROFILE` naming a missing or invalid profile, `new Client()` throws `Anthropic\Core\Exceptions\AnthropicException`. Correct the name or unset the variable.

The missing file matters too. The last source in the lookup is the active profile on disk, meaning whichever profile `active_config` names. Without one named there, the SDK uses `default`. Older versions loaded no profile when that file was absent, so a client that finds nothing earlier in the lookup may now authenticate with your `default` profile.